The bedtime-story app crashed on its first request after a dependency refresh pulled in the `anthropic` Python SDK 1.x. The traceback ends in a `TypeError` at this line:

```python
with client.messages.stream(..., top_p=0.9) as stream:
```

Nothing is wrong with the value 0.9. In 1.x, `top_p`, `temperature` and `top_k` were taken out of the method signatures, so the SDK does not accept the argument at all. Switching helpers will not dodge the error, because the same removal applies to `messages.create()`, `messages.stream()`, `messages.parse()`, the matching `beta.messages` methods and `beta.messages.tool_runner()`.

Delete the argument. Moving it into `extra_body` is the exception, reserved for code that still sends API version `2023-06-01`, pins a model that accepts the setting (Claude Sonnet 4.6, for instance) and visibly depends on it.